**If I skip the slash commands and simply ask Claude how to build my payment flow with the Stripe plugin installed, which API will it point me to?**

The CheckoutSessions API, according to the Stripe plugin's listing in the Claude plugin marketplace on claude.com. The listing says that when you ask Claude about Stripe best practices while implementing payment flows, you are guided using Stripe's recommended CheckoutSessions API and modern payment methods. It presents asking Claude as a way to use the plugin alongside the `/explain-error` and `/test-cards` commands. The listing also says the plugin favors Stripe-hosted checkout and the Payment Element and warns against legacy patterns like the Charges API.